**Does a thorny transit study need maximum thinking?**

Questions sent to an urban planning group's Claude API research agent are difficult: how did congestion pricing change bus ridership across a dozen cities? The lead developer reasons that hard questions justify `high` effort and has never tried anything else.

Difficulty alone does not establish that. On one deep-research benchmark in Anthropic's published results, scores were nearly level across `low`, `medium` and `high` effort while cost per task climbed. Effort, available on models that expose the parameter, scales thinking and tool-call depth, and more of it does not always add accuracy.

Only an effort sweep on this workload gives the answer. Send requests that are byte-identical except for `output_config.effort`, on the same model, with each level in a separate session and a known hard case included. A flat curve means the lower setting does the work; a steep one means the higher setting is earning its cost.